Dana runs a small online candle shop and handles its marketing in Omnisend. She already uses Claude for everyday work, and she wants one place where she can set up her marketing, study how it performs and make it better, rather than treating these as separate chores.

Omnisend MCP is the listing that addresses this. It appears in the Claude marketplace at claude.com/marketplace/plugins/omnisend-mcp, under the line "Build, analyze, and improve your Omnisend marketing". Those three verbs match Dana's three needs: building covers campaigns, automations and segments, analyzing covers exploring her Omnisend data, and improving covers asking what to work on next. All of it happens from Claude. To get started, Dana opens the listing page and uses its "Add to Claude" button, which opens in a new tab.